A newly promoted HR lead at a regional logistics firm has an open afternoon and wants Claude ready for her team by the end of it. She assumes the preparation will be a long project.

Getting Claude ready for HR work takes a few minutes and has three parts. The first is connectors, which give Claude access to apps the team already uses, such as Google Drive or Microsoft 365. The second is a project, a place that holds reused files and instructions, where she adds the employee handbook and templates. The third is the Human Resources plugin, which adds a set of HR skills at once; a skill is a saved set of instructions for one task. She does this setup once, and afterward the chats she starts in her HR project begin from the handbook and templates.